A Model Context Protocol (MCP) Working Group, as the design was accepted, does not need a parent Interest Group to own it or start it; input from an Interest Group is welcome as a justification but not required. A mandatory hierarchy would have shown the progression of ideas more plainly, yet it would also have created another governance layer and departed from the way informal groups were working at the time. The discarded alternative was the "sponsor" Interest Group requirement, described in SEP-1302 (created 2025-08-05, status Final).